**Fixes for dropped frames in Zoom raw video capture**

The Zoom plugin's raw video capture guide lists four solutions for performance issues or dropped frames in the Zoom Windows Meeting SDK. The first is lowering the resolution:

```cpp
videoHelper->setRawDataResolution(ZoomSDKResolution_360P);
```

The second is processing frames in a separate thread, and the third is using a frame queue or buffer. The fourth applies if processing is slow: skip frames, handling every 2nd or 3rd one.